Seeing how ChatGPT, Gemini, Perplexity and Google AI Mode cite a brand is the purpose of Botify's AI Visibility feature. A Claude marketplace listing on claude.com tells users to "Use AI Visibility to see how ChatGPT, Gemini, Perplexity, and Google AI Mode cite your brand." The plugin that the listing presents for doing this from Claude is Botify MCP.